Four variants make up the response type for listing a project's collaborators in the Claude Compliance API: `User`, `Group`, `Organization` and `OrganizationRole`. Code that calls `GET /v1/compliance/apps/projects/{project_id}/collaborators` to get the users, groups, and organization-wide grants on a project works with a type that can take any one of those four forms. The API reference names that type `CollaboratorListResponse` and writes its definition this way:

```
CollaboratorListResponse = User or Group or Organization or OrganizationRole
```